**Handling one error type or interrupt source with a Claude Code hook**

To run a Claude Code hook for rate limits and no other error, set its matcher to `rate_limit` on the event that filters by error type, `StopFailure`. That event also recognizes `authentication_failed`, `oauth_org_not_allowed`, `account_on_hold`, `billing_error`, `invalid_request`, `model_not_found`, `server_error`, `max_output_tokens`, `cloud_credential_error` and `unknown`. Telling apart where an interrupt came from (`user`, `session` or `system`) is the job of the matcher on a different event, `Interrupt`.